An IT support technician gets a ticket: an account manager added a PowerPoint plugin to Claude and wants to know what else must be in place before Claude can touch his slides.

For the auxi plugin from the Claude marketplace, the requirements form a short checklist:

1. An active auxi license.
2. Microsoft PowerPoint with the auxi add-in installed.
3. The add-in running and signed in.
4. A presentation open.

These matter because the plugin lets Claude work directly in the open presentation through the add-in, so an installed add-in that is closed or signed out does not meet the requirements. The technician should also note one further condition: if the account manager wants to insert bios, tombstones or library slides, an admin must have set up the organization's content library in auxi.